**Q: Why does Claude Code v2.1.207 want me to trust a plain folder before using the allow rules in my `.claude/settings.local.json`? There's no repository here, so can't it just see that?**

Seeing that requires running git. On v2.1.207 and later, Claude Code determines that a folder isn't inside a repository by running git, and it holds off on that check until you've accepted the trust dialog. In an untrusted folder outside a git repository, your local allow rules therefore stay unapplied and you get the "this workspace has not been trusted" warning. Run `claude` in that folder and accept the dialog.

Your home directory and any other configuration home are exempt, so they don't wait for the dialog.